The role of task budgets, currently in beta on the Claude API, is to let a developer state an explicit budget for a model. They are relevant because context awareness tags, which the API injects so that a model can track its remaining context window, go only to Claude Sonnet 4.5 and Claude Haiku 4.5. Every other Claude model gets no such tags. One condition applies: task budgets work only on a model that supports them, so support should be confirmed for the chosen model first.